The tres-rollup-rules skill in the TRES Finance plugin for Claude Code acts on validation results before showing any proposed rollup rules. It drops a candidate that matches 0 sub-transactions, because such a rule would do nothing. It fixes configuration problems: inverted dates, a min greater than the max, an identifier on the wrong direction, mutually exclusive prefixes, or a bad cutoffTime. Candidates that were dropped, or whose fixes remain unresolved, do not proceed to Step 3, where the results are presented.